Leadership of the group building Model Context Protocol (MCP) Inspector V2 comes from three organizations: Futurescale, Nordstrom and TeamSpark.ai. Their people, all Maintainers serving ongoing terms as WG Leads of the Inspector V2 Working Group, are respectively Cliff Hall, Ola Hungerford and Bob Dickinson. Anthropic appears in the membership list at Member level rather than among the leads, through Tobin South.